A sailing-route planner on Claude Fable 5.1 needs shorter requests, and the skipper's app can manage without the last few exchanges word for word. Today its Python code sends `summarize(messages[:-k])` followed by `messages[-k:]`, and the thinking in that tail no longer verifies.

The cause is the Claude API's preserved-thinking prefix check, which requires the conversation before a replayed `thinking` block to be unchanged. Shrinking history on the client while replaying later turns produces the breaks `rolling_truncation`, `tail_kept` or `compaction_summary`.

Simple compaction fits this app. The request carries a summary plus the skipper's new turn, and nothing older than the summary is replayed. With no earlier turns resent, no old thinking block has to verify against altered history. Server-side compaction and context editing are the other ways to avoid the same three breaks.